An audit that flags plugins lacking a description could wrongly flag a Claude Enterprise organization's entire inventory. Each plugin and version in a Plugins API response can carry `null` for `description`, `release_notes`, `display_name`, `components`, and `manifest_version`, whether or not a value was declared. This happens while the customer-managed encryption key that encrypts those fields is unavailable, so results gathered in that window cannot establish that a value is missing.